**`runToolsEagerly` is not a concurrency setting**

`runToolsEagerly` (Python: `run_tools_eagerly`), given to the SDK tool runner along with `stream`, lets a browser or computer call begin while Claude's response streams. It adds no parallelism. Each toolset, in beta in the TypeScript and Python SDKs, keeps running one call at a time and follows the order in which Claude wrote them. When one fails, that toolset's remaining calls in the turn are still stopped.